Each time someone joins Amara's five-person backend team, she sends them a chat message with the command that connects Claude Code to the team's error tracker. People miss the message or mistype it.

Project scope removes that step. An add command for an MCP (Model Context Protocol) server writes to local scope unless told otherwise. To share the server with the team, Amara adds `--scope project`:

```bash
claude mcp add --transport http --scope project example https://mcp.example.com/mcp
```

The flag works with `claude mcp add-json` too. Alternatively, she can write the entry by hand under `mcpServers` in `.mcp.json` at the project root and commit that file.

A project-scoped server from `.mcp.json` still has an approval step. Until a teammate runs `claude` from the project folder and approves the server when asked, it shows as `Pending approval` for them.